**Do I resend the project number, bucket name and region when asking Anthropic to verify my Google Cloud Storage setup from Python?**

You don't. The activate request has no body, so the Python SDK call takes just the ID of the External Storage, which is Anthropic's record of the bucket you registered for Enterprise Frontier Safeguards customer-owned storage (beta):

```python
client = anthropic.Anthropic()

storage = client.beta.organization.external_storage.activate(
    "estrg_01SDCCSbTxrXDpWc1phhtcfK"
)

print(f"status: {storage.status.type}")
```

Replace the ID with the one returned at registration. When all of Anthropic's checks pass, `storage.status.type` is `available`. Clicking **Test setup** in the Claude Console issues this very request. After a Terraform apply, give the grants 10 minutes to take effect before you call it.